A gas safety certificate (CP12), central heating maintenance, a boiler service or repair, and basic electrical or plumbing work count as common, straightforward jobs, and for these Claude can bring up options with a fixed price. The fixed-price options are called Checkatrade Express, and Claude gets them through the Checkatrade plugin, which serves users with a UK postcode.